A commit-message style that is yours alone and a release checklist tied to one project call for different homes in Claude Code. Each becomes a custom Agent Skill by being written as a directory with a `SKILL.md` file inside. The style guide is personal, so its directory goes under `~/.claude/skills/`. The checklist belongs to the project, which puts it in `.claude/skills/`.